`${CLAUDE_EFFORT}` is a placeholder that skills in Claude Code, Anthropic's agentic coding tool, can write into their content. It refers to the current effort level. Support for it arrived in Claude Code 2.1.120, and since that version a skill's text can reference the effort level with exactly this syntax:

```text
${CLAUDE_EFFORT}
```